**`(disk full)` in a `/goal` warning**

`(disk full)` appears in the warning Claude Code prints when it clears an active `/goal` completion condition because the disk is too full to renew your claude.ai login. This applies when Claude Code manages its own credentials. To recover, free space on the disk that holds the Claude Code config directory, and then set the goal again with `/goal <condition>`.